"Channels Claude can search" is an admin setting in Claude Tag, added in the Claude Code 2.1.283 release on September 25, 2026. It limits Claude's Slack search to the public channels that Claude has been added to. An admin can set it at three levels: per organization, per workspace, or per channel.